One bakery chain, three identifiers: that was the draft design for a shift-rostering assistant that already serves its customers on the Claude API and is expanding to Microsoft Foundry and Amazon Bedrock. The architect planned a fresh Anthropic organization per cloud, and a colleague suggested reusing the organization the staff use internally.

Both ideas are wrong for user profiles, the records that attribute Claude requests to end customers. A business that serves end customers on the Claude API and also uses Amazon Bedrock, Claude Models on Google Cloud (Google managed), or Microsoft Foundry should create every user profile in the organization that serves those customers on the Claude API. It should not use a new organization for each platform, nor a separate organization kept for its own usage.

The bakery chain then has a single user profile and a single ID across the Claude API and those platforms.